A graduate student named Wen has downloaded a set of example agent safeguards and wants them active in her thesis analysis project before a long coding session this evening. She needs to know which commands to type and in what order.

The Claude Code config in Anthropic's repository anthropics/cwc-long-running-agents installs in three steps, starting from the `claude-code-config` directory that holds the `.claude/` folder:

```bash
cp -r .claude/ /path/to/your/project/
chmod +x /path/to/your/project/.claude/hooks/*.sh
cd /path/to/your/project && claude
```

The first command copies the folder into the project. The second makes the hook scripts executable. The third moves into the project and starts Claude Code there. Wen replaces `/path/to/your/project` with the location of her own project. The hooks also require `bash`, `git` and `python3`, and without python3 they silently no-op.